**Q: What does trade secret mode actually output?**

Trade secret mode of the infringement-triage skill, found in the ip-legal plugin of Anthropic's claude-for-legal repository, produces three groups of flags: secrecy, measures and misappropriation. Secrecy concerns whether the information was a secret, measures concerns the steps taken to protect it, and misappropriation concerns how it was acquired, disclosed or used. Within each group, the skill tells Claude to show what cuts each way. The output also includes routing according to posture. None of the three groups amounts to a verdict, since the skill never concludes infringement or non-infringement and leaves that decision to an attorney.